A pipeline that manages Claude API organization resources through federation needs a rule granting `org:admin`, and that rule has to be created and managed in the Claude Console. The same goes for every scope apart from `workspace:developer` and `workspace:inference`. Those two are all that the API permits when you write a federation rule, for instance with the Anthropic Terraform provider, and the limit applies to the rule's `oauth_scope`.